Third-party app support in Claude on iOS extends message and email drafting beyond Apple's Messages and Mail apps. A message that Claude drafts can go to messaging platforms such as WhatsApp, Slack, Messenger and Signal. An email that Claude composes can open in another email platform, such as Gmail or Outlook, with the subject and content pre-filled. The user reviews the draft in that app and sends it there as usual.